A user who is getting ready to interview candidates, or who writes "how should we interview", "scorecard for", "interview plan for" or "interview questions for", matches the trigger conditions of one skill in Anthropic's human-resources plugin. Those conditions lead Claude to interview-prep, the skill for structured interview plans in the anthropics/knowledge-work-plugins repository on GitHub.